Renaming a plugin marketplace is not possible, since its `name` never changes while it exists. Code that already parses a plugin's `owner` can reuse that logic for marketplaces, whose `owner` has an identical shape, for instance `{"type": "organization"}`. Each marketplace also reports a `source` of `github`, `gitlab`, `public_git` or `manual`. In the Claude Enterprise Plugins API these fields belong to the object with a `marketplace_` ID and the type `plugin_marketplace`.